**Signs that an agent has too many tools**

An agent that does worse on existing tasks after new tools are added may have hit its capacity for managing tools. Two related symptoms are trouble picking the right tool from a large set (often 20+) and confusion about which domain applies when the tools cover unrelated areas, for example database operations, API calls and file system operations. Anthropic labels these symptoms degraded performance, quantity and domain confusion. In its January 23, 2026 article "Building multi-agent systems: When and how to use them," they are the signals that tool set specialization would help.